Ingrid writes planning software for event venues. She wants one model to draft each plan but get a second opinion from another model at the hard decision, without sending a second request.

The advisor tool does this. It is a server tool, in beta as `advisor-tool-2026-03-01`, that lets the executor (the model on the request) consult an advisor model mid-turn, in the same request. The executor has to sit at or below the advisor.

The Building blocks code-along in Anthropic's `anthropics/cwc-workshops` repository shows it:

```bash
python 04_advisor.py
```

There, Haiku 5.5 is the executor, with one server tool, `advisor`, backed by Opus 5.5. At the judgment call Haiku 5.5 consults Opus 5.5, then writes the plan itself. The last lines show what each model billed. Ingrid can set `EXECUTOR` to the suggested alternative, `claude-sonnet-5-5`, and run it again.